During his master's program, Tomas linked his university login to Claude. He has since graduated, uses Claude Max, and wants Claude to work with the files in his personal OneDrive instead.

On Free, Pro, Max, and Ultra plans, Claude's Microsoft 365 connector can be switched between a work or school account and a personal account by disconnecting and reconnecting:

1. Go to your connectors at claude.ai/customize/connectors/yours.
2. Select **Microsoft 365**.
3. Select **Disconnect**, found on the page or in its three-dot menu.
4. Connect again with the other account.

Tomas chooses **Personal account** when he reconnects, since each option accepts only its own kind of account. The same steps work in the other direction. Team and Enterprise plans support work or school accounts only, so a personal account can't be connected on those plans.